**Q: Is there an on/off switch for tools coming from a remote MCP server, and is it per server or per tool?**

There is, and it works at both levels. In Claude's MCP connector (beta, Messages API), the boolean `enabled` determines whether a tool is turned on. You set it inside the `mcp_toolset`, the entry in `tools` that configures one server's tools. Left unset, it is `true`.

Place it in `default_config` to cover the whole set, or under a tool's name in `configs` to affect that tool alone:

```json
{
  "type": "mcp_toolset",
  "mcp_server_name": "google-calendar-mcp",
  "default_config": {"enabled": true},
  "configs": {"create_event": {"enabled": false}}
}
```

This turns off `create_event` and leaves the rest on. The `default_config` line only restates the default, so you could omit it.